**Decision guide: where the locale fields come from in smb-onboard**

The smb-onboard skill in Anthropic's Small Business plugin keeps three locale fields in the owner profile: country, currency and financial year end. Its checklist tells Claude to find them according to what is connected.

**Is an accounting ledger connected?** As soon as the first ledger connector is live, Claude is to read the organisation record before the recipe (the skill's demonstration run) starts. It fills the three fields without asking the owner and takes what the connector exposes. The tools are:

- QuickBooks: `company_info`
- Xero: `get_organisation_info` and `get_organisation_financial_year`
- MYOB: `myob_get_financial_year_dates`
- NetSuite: `ns_getSubsidiaries`, for country and currency, with a question to the owner about the year end if the connector does not expose it
- Zoho Books: `get_organization`

**Is there no ledger, but a storefront or point-of-sale connector?** Claude is to read the shop record of whichever one is connected. Shopify's `get-shop-info` gives country and currency, and Square's merchant record, reached through `make_api_request`, gives `country` and `currency`. Neither holds a financial year end, so the only question is "When does your financial year end?" Country and currency are not asked again.

**Is neither connected, or is the record missing a field?** One question goes into the interview: "Which country is the business in, and what currency do you invoice in?" The financial year end takes the country's common convention only after the owner confirms it.

**Is this a returning owner with an older profile?** A `## Business context` block written before these fields existed may lack a Country, Currency or Financial year end line. Claude is to read the values from the ledger if one is connected and otherwise ask the one locale question. It updates only those three fields and does not repeat the interview.